Cyclists describe odd noises to a bike repair app, which wants Claude Sonnet 4.6 to reason through possible causes and then return a tidy JSON diagnosis. Worried that a fixed format would cramp the reasoning, the developer makes two calls: one for open-ended analysis and a second to format it.

Protecting the reasoning doesn't require that split. Structured outputs on the Claude API take a JSON schema, which the API compiles into a grammar. On Claude 5.5 and earlier models, Claude Sonnet 4.6 among them, grammar state resets between sections of the response. Thinking, the section where Claude reasons before answering, therefore stays free of the schema.

The developer can use thinking and the diagnosis schema together in one request. The app should parse the final answer as JSON and shouldn't expect the thinking text to follow the schema.